A legal operations manager who filled in his settings long ago no longer remembers what he chose, or even what can be changed. He uses the Legal Builder Hub, the community-skill plugin in Anthropic's claude-for-legal repository.

Running `/legal-builder-hub:customize` gives him an overview before anything is edited. The `customize` skill tells Claude to list the profile in groups, each with a one-line summary of its current value. There are eight sections:

1. Company / who you are
2. Practice profile
3. Installed starter pack
4. Watched registries
5. Update preferences
6. QA strictness
7. Skill install defaults
8. Integrations

After the map, the skill has Claude ask: "What would you like to adjust? Pick a section, or describe the change in your own words." He can read his current values first and then name the one he wants changed.